Judging LinkedIn Lead Gen Forms on the quality of their leads rather than only on volume involves setting cost per lead beside cost per qualified lead from the CRM. Form opens, completion rate, fields and custom questions are examined too. LinkedIn Ads Skills by PaidSync.ai, a plugin in the Claude marketplace, lists a skill that both reviews and builds these forms on that basis: `linkedin-lead-gen-forms`.